**Where does the compliance key go in the request?**

*Unsure which header carries it, and what to send for an org-wide export by last update. We're on Claude Enterprise.*

Put the Compliance Access Key in `x-api-key` and send `anthropic-version: 2026-10-21` beside it. The filters travel as query parameters, which `curl -G` with `--data-urlencode` builds for you:

```bash
curl --fail-with-body -sS -G \
  "https://api.anthropic.com/v1/compliance/apps/chats" \
  -H "x-api-key: $ANTHROPIC_COMPLIANCE_ACCESS_KEY" \
  -H "anthropic-version: 2026-10-21" \
  --data-urlencode "order_by=updated_at" \
  --data-urlencode "updated_at.gte=2025-06-01T00:00:00Z" \
  --data-urlencode "limit=100"
```

This Compliance API call has no `user_ids[]`, so it spans every chat the key covers. It sorts by update time, starts at June 1, 2025, and sets the page limit to 100. The key needs the `read:compliance_user_data` scope.